**How to Look Up and Read Your Organization's Messages API Rate Limits on the Claude API**

These steps use the List Organization Rate Limits endpoint and the `BetaOrganizationRateLimitValue` object, both documented in the beta organization part of the Claude API reference.

1. **Send the request.** Make a GET call to the path below. This is List Organization Rate Limits, and what it lists is your organization's rate limits for the Messages API.

   ```
   GET /v1/organizations/rate_limits
   ```

2. **Identify the limiter.** In a `BetaOrganizationRateLimitValue` object, start with `type`. This string field tells you the limiter type, which is the kind of limit in question. One documented example is `input_tokens_per_minute_cache_aware`, and another is `requests_per_minute`.

3. **Read the amount.** Move next to `value`, the object's only other field. It is a number rather than a string, and it gives the limit value configured for the limiter type you found in step 2.

4. **Keep the two fields together.** If you record or display a limit, store `value` alongside its `type`. A number configured for `requests_per_minute` applies to that limiter type, and a number configured for `input_tokens_per_minute_cache_aware` applies to its own.

5. **Treat the sample strings as samples.** The reference introduces `requests_per_minute` and `input_tokens_per_minute_cache_aware` with the words "for example" and types the field as `string`. Code that reads `type` should not assume those two are the only limiter types.